**Three lead replies compared: what fails and what works**

Anthropic's Small Business plugin, in the GitHub repository anthropics/knowledge-work-plugins, includes a skill called speed-to-lead that drafts fast answers to prospects. Because it works quickly and unattended, its errors reach people before anyone can catch them, so it ships with a gotchas reference of failure modes that cost real leads or reputation. Three of them contrast a weak response with a strong one.

| Situation | What fails | What Claude is told to do |
|---|---|---|
| A prospect asks a question | "Thanks for reaching out, we'll be in touch shortly" | Answer the question that was asked |
| The reply needs warmth | "I've been following Ridgeline for a while and love what you're building." | Reference only what the prospect wrote in the inquiry |
| The job is out of scope | Send nothing | Give a short, honest reply that can point to another provider |

The generic acknowledgement fails because the prospect already assumed someone would follow up. It buys nothing and spends the one moment when a real answer would have won the job.

Invented familiarity gives the sender away just as a template does. An instant reply makes it worse, since the timing shows that nobody could have looked.

Silence on an out-of-scope request reads as being ignored, and in a small market it leads to "nobody ever got back to me" reviews. The file offers this alternative, and says that owners consistently report referral flow coming back from it:

```
Straight answer: commercial kitchen refrigeration isn't something we're
certified for. Basin Cooling handles this — ask for Teri, tell her I sent you.
```